# How the clinical-trial-protocol Skill Organizes Drug and Biologics Research

Anthropic's anthropics/healthcare repository contains a Claude Code skill, clinical-trial-protocol, that begins protocol drafting with regulatory research. That research branches on the kind of intervention recorded in `waypoints/intervention_metadata.json`. Step 2.2, Drug/Biologics-Specific Regulatory Research, runs only when intervention_type is "drug" or "biologics". During this step Claude is told to keep the user informed whenever it queries a database or reviews a document.

The step's resource table is built around the IND (Investigational New Drug) process and four application pathways. These are the NDA (New Drug Application), the ANDA (Abbreviated New Drug Application, used for generic applications), the 505(b)(2) pathway, and the BLA (Biologics License Application). For pathway selection, the table links FDA guidance on determining whether to submit an ANDA or a 505(b)(2) application.

Four citations to Title 21 of the Code of Federal Regulations (CFR) anchor the table. IND requirements are found in 21 CFR 312, and NDA regulations in 21 CFR 314. BLA regulations come from 21 CFR 601. Manufacturing requirements are covered by 21 CFR 210-211, labeled cGMP (current good manufacturing practice).

A separate category deals with the submission itself. For electronic submission standards, the skill points to FDA's eCTD format, the electronic Common Technical Document. For guidance on how the CTD (Common Technical Document) is structured, it lists FDA's CTD organization guidance. The README adds that generated protocols do not replace biostatistician review, FDA Pre-Submission meetings or legal review.